The nCino MCP, a connector between Claude and an nCino environment, supports several kinds of lookup. An administrator can ask Claude which sandbox orgs they have access to. They can also have Claude search nCino help documentation and known issues, and review the contents of a release along with its package dependencies. All of these requests are made in conversation with Claude.